Priya runs a nightly script that summarizes new pull requests with `claude -p`, Claude Code's non-interactive mode. One morning the job had stopped with `Not logged in · Please run /login`, and the debug log held a second, longer line:

```text
Could not resolve authentication method. Expected one of apiKey, authToken, credentials, config, or profile to be set. Or for one of the "X-Api-Key" or "Authorization" headers to be explicitly omitted
```

That line means the session reached the API client without any credential. When an interactive, `-p`, or Agent SDK run shows "Not logged in" and this string appears in its debug log, the "Not logged in" fixes apply. Priya can run `/login`, confirm that `ANTHROPIC_API_KEY` is set and exported in the shell that launches `claude`, or, because nobody can log in interactively at night, configure an `apiKeyHelper` script that fetches a key at startup.